Hana runs a small bakery and used Claude to draft a cash-flow forecast for a second shop. It reads well, but she has never built a forecast and cannot tell a sound one from a shaky one.

Her problem is the one most often named in Anthropic's study of Claude Academy participants, published 2026-09-10 as "How people check Claude's work." Lack of subject expertise was the biggest named barrier to discernment, which means judging whether AI output is accurate and relevant. The participants were self-selected and skewed experienced and technical.

The report recommends building a panel of experts. Hana decides in advance whom she would call for a second read in domains outside her expertise, perhaps a friend who keeps books, and reaches out before she ships the forecast. She then returns the favor when someone brings her a question in her own field.